A market-research assistant must run several lookups in sequence. The developer suspects that multi-step calls need a special reasoning mode, and her renderer expects all reasoning at the top of a response.

The Claude API feature involved is interleaved thinking, which changes where thinking blocks appear. It is not a requirement for chaining: Claude can string tool calls together with it or without it.

Interleaved thinking covers both client tools and server tools. The server tool case affects her renderer, because a single response can then hold thinking blocks between its calls. Code that reads one `thinking` block at the start and treats the remainder as calls and text would mishandle such a response. The renderer should walk the content in order and handle a `thinking` block wherever it shows up.